**A container dependency that rules out zero data retention**

Thirty days is the longest that data is retained in a Claude API code execution container, and a feature that rests on those containers takes on that period. Data handled this way falls outside Legacy zero data retention and Enterprise Frontier Safeguards ZDR (in beta), and HIPAA readiness does not apply to it. One such feature is programmatic tool calling, which uses the `code_execution` tool in a `/v1/messages` request.